**What is the again.md prompt for in the claude-quickstarts pull request review crew?**

It asks for a second pass. The pr-review-crew quickstart, in the GitHub repository anthropics/claude-quickstarts, is a crew of Claude agents that reviews each pull request that is ready for review. Its prompt file `prompts/again.md` tells the reviewing agent to return to its own work before it stops. The file opens with this sentence:

```text
Go back over your review once more before you finish.
```

The rest of the prompt directs that pass: look for a second fault where one was found, check what the change removed, run what has not been run yet, and report only findings that are new.